**Building a searchable database from years of old contracts. Can Claude pull out who signed, when, and which clauses apply?**

Yes, this is metadata extraction, and it is a good use of Claude. Claude can automatically extract and categorize important metadata from legal documents, including the parties involved, dates, contract terms and specific clauses. Once that information is pulled out and organized, a large document set becomes easier to search, analyze and manage. Creating searchable databases of legal information is one of the uses where this helps most, and the same capability supports contract management and compliance checks. Decide on the specific details you want before you begin, since Claude needs clear direction on what to include.